An admin at an agricultural equipment maker accepted the terms for a safeguards beta on Claude Platform on AWS, yet the organization behind its parts-lookup assistant still has no access. Nobody was asked anything about health data along the way.

Enterprise Frontier Safeguards (EFS) access has two requirements: accepted terms, and a record at Anthropic that the organization doesn't process protected health information (PHI). The second may be missing here.

If the Verification Portal asks about PHI, the admin follows its prompts. If it doesn't ask, the admin has the Anthropic account team add the record. That record rules out HIPAA readiness for the organization. One exception applies: a company with both a Business Associate Agreement and Legacy Zero Data Retention shouldn't make this confirmation for its current organization, and uses a new organization for EFS.